**Notes from Cowork requires memory**

**Notes from Cowork** is an item in **Settings > Privacy > Import** after Claude Desktop migrates from a cloud provider to Claude Enterprise. A user can add it to memory only while memory is turned on in their settings. Some IT teams ask for memory to be on first. In that case the user signs in to claude.ai in a browser with the company account and turns memory on before starting the migration steps.